**A colleague keeps mentioning "intent.md" when we talk about planning work with Claude. Is that just another name for the full requirements document?**

No, intent.md comes before the requirements document. In "The AI-native SDLC playbook", a Claude Academy course on using Claude across the software development lifecycle (SDLC), `intent.md` is a short file kept under version control. It states three things: what is wanted, why it is wanted, and under which constraints. The requirements and design spec is what you get out of it. In one working session with Claude, the `intent.md` file becomes that spec, and being able to explain how this happens is one of the course's learning outcomes.